**Keeping a conversation alive when a thread request is unsupported**

By default, the SDK thread helper for Claude's message threads (beta) doesn't absorb a `thread_unsupported_request` error, nor a `thread_fingerprint_mismatch` error, so the application has to handle them. An application that prefers ordinary requests without `thread` after the first kind chooses the value `continue_unthreaded` when it creates the helper. Ruby writes it `:continue_unthreaded`, Java `CONTINUE_UNTHREADED`, C# `ContinueUnthreaded`, and Go `BetaMessageThreadUnsupportedRequestBehaviorContinueUnthreaded`. The option that takes it is `unsupported_request_behavior`, named `unsupportedRequestBehavior` in TypeScript, Java, and PHP and `UnsupportedRequestBehavior` in Go and C#.